**Worked example: finding where a Claude Managed Agents session got stuck**

A developer tracks her agent definitions as repository files, using the `ant` CLI's `ant apply` command to manage them as Claude Managed Agents resources. One session seems to have stalled.

She begins by watching it live. The `stream` command emits events to stdout as they come in:

```bash
ant beta:sessions:events stream \
  --session-id session_01JZCh78XvmxJjiXVy3oSi7K --format jsonl
```

Next she wants to inspect the agent, but she pastes an ID from an old note:

```bash
ant beta:agents retrieve --agent-id agent_011CZZVDfwpymJkThABEftc3 \
  --transform-error error.message --raw-output
```

No agent has that ID. The CLI shows a status line ending in `404 Not Found`, and beneath it the unquoted text `Agent not found.`, which is the `error.message` field she selected.

To get a valid ID, she asks a list endpoint for bare IDs. Because `--transform id --raw-output` puts one ID on each line, tools like `head` or `xargs` need no extra parsing. She takes the first agent and lists its versions:

```bash
FIRST_AGENT=$(ant beta:agents list --transform id --raw-output | head -1)
ant beta:agents:versions list --agent-id "$FIRST_AGENT" --format jsonl
```

Finally she delegates the analysis. Her `ant` installation is authenticated, so Claude Code can run the commands and read their structured output without any integration code. She types: "Pull the events for session `session_01JZCh78XvmxJjiXVy3oSi7K` and tell me where the agent got stuck." The same setup handles other chores, such as uploading each PDF in `./reports` to the Files API and printing the IDs.